**Login or federation rule? Reaching a workspace that Terraform just created**

Once one Terraform configuration has created an `anthropic_workspace` with the beta `anthropics/anthropic` provider, Claude Managed Agents resources for that workspace go in a second configuration. They can't share an apply: sign-in happens ahead of planning, and the workspace is fixed by the credential. The second configuration needs a credential for the new workspace, and there are two sources.

| | Login | Federation rule |
| --- | --- | --- |
| Obtained by | `ant auth login --profile <new name> --workspace-id <id>` | The first configuration creates a rule for the workspace |
| Extra work in the first configuration | None | Add the rule's service account to the workspace with `anthropic_workspace_service_account` |
| Usual setting | A terminal | A pipeline |

With either one, set `workspace_id` in the second configuration's provider block:

```hcl
provider "anthropic" {
  organization_id = var.organization_id
  workspace_id    = var.workspace_id
}
```

For these credentials the argument doesn't select the workspace. It is a check that makes the provider stop when the credential acts somewhere else.

Teardown deserves thought while you are setting up. Destroying the workspace from the first configuration archives it for good, and its API keys end. In the second configuration, destroying a skill removes every version of it. Other types are covered on the provider's deletion-protection docs page and the Terraform Registry.

Where a resource is guarded by `deletion_protection`, which defaults to on, a destroy or replacement fails until a separate apply disables it. Not all types have the setting, so inspect the plan and get the owner's agreement before destroying anything.